A marketing manager wants a legal read on next month's plan and starts by typing just two words to describe it. That gives a reviewer little to work with. The compliance-check skill in Anthropic's Legal Productivity Plugin, which checks a proposed initiative for applicable regulations, approvals and risk areas, is run like this:

```
/compliance-check $ARGUMENTS
```

The argument is the action or initiative to check, and the skill offers three tips for writing it. Be specific: "We want to email all our users" is better than "marketing campaign." Include the geography, because compliance requirements vary by jurisdiction. Mention what personal data is involved, because that drives most compliance requirements. He rewrites his description to say what will be sent, where recipients are and which data is used. The command does not provide legal advice.